Call records, analytics and automation point to the Zoom Phone REST API together with webhooks, while a softphone embedded inside a web app points to Zoom Phone Smart Embed (an iframe with postMessage). This split between data needs and embedded calling comes from the routing guardrail in the Zoom plugin's `build-zoom-phone-integration` skill, part of the partner-built plugins in Anthropic's knowledge-work-plugins repository.